**Q: Every time I start a new session, my agent has to chew through all the old material again to get back to where we were. Does Meko do anything about that?**

It is meant to. Meko, a data-persistence plugin in the Claude marketplace, saves AI conversations and extracts facts from them into searchable memory. The purpose, as Meko's listing puts it, is that work from an earlier session doesn't have to be reprocessed from all the individual pieces of data. An agent has two things to draw on afterward: the saved conversation itself and the facts pulled out of it, which can be searched.